The Claude Code Action FAQ recommends two checks, one before the action is put to serious use and one after Claude has done its work. First, test the action in a separate branch before using it on important pull requests. Second, review Claude's changes carefully before merging them. These appear as items 4 and 6 in the FAQ's list of best practices for anthropics/claude-code-action, a GitHub Action that can answer questions and implement code changes on PRs and issues.